**YAML request bodies for `ant messages create`**

`ant messages create` reads a Claude Messages API request body written as YAML in a heredoc. A schema for structured outputs, which make Claude's response follow a JSON schema, can therefore be YAML too, with its fields listed under `output_config.format.schema.properties`.

```bash
ant messages create <<'YAML'
model: claude-opus-5-6
max_tokens: 1024
messages:
  - role: user
    content: John Smith wants to schedule a demo.
output_config:
  format:
    type: json_schema
    schema:
      type: object
      properties:
        demo_requested: {type: boolean}
      required: [demo_requested]
      additionalProperties: false
YAML
```